Getting started with self-hosted Claude Managed Agents depends on having access first. If a Claude Console organization that you belong to has already been granted it, sign in to the Claude Console and switch to that organization. Otherwise access has to be requested, and the people to contact for that request are your Anthropic account team.